Mira maintains a small open-source library and does most of her coding on an aging laptop. She wants an AI coding agent to work on her repository, but she would rather the work happen somewhere other than her own machine, and she has no server to spare for it.

Claude Code on the web matches that wish. Claude Code is Anthropic's agentic coding tool, and Claude Code on the web is the form of it that runs Claude Code sessions on cloud infrastructure managed by Anthropic. Mira reaches it at claude.ai/code. Because Anthropic manages the infrastructure, the session runs in Anthropic's cloud instead of on her laptop or on a server that she would have to operate herself.